# Three per-account mechanisms in a multi-tenant Zoom app, compared

A multi-tenant app serves many customer accounts from one codebase. The Marketplace Publishing & ISV Guide in the partner-built Zoom plugin (Anthropic's knowledge-work-plugins repository) shows example code for three jobs that each depend on identifying the customer account.

| | Data residency | Rate limiting | Deauthorization test |
|---|---|---|---|
| Purpose | Store a customer's data in the matching region | Cap requests per customer | Confirm cleanup after an uninstall |
| Input | `data_residency_region` from the account info | The `x-account-id` header | A test `account_id` |
| Mechanism | A storage client for the mapped region | `express-rate-limit` with a `rate-limit-redis` store | A simulated `app_deauthorized` webhook |
| Fallback | `us-east-1` | `req.ip` | None shown |

Data residency means keeping data in a region tied to the account. In the example, US maps to `us-east-1`, EU to `eu-west-1`, AU to `ap-southeast-2` and IN to `ap-south-1`; any value outside the map falls to `us-east-1`.

The rate limiter is mounted on `/api/` and uses the Redis prefix `rl:`. Each customer gets 100 requests in a one-minute window. When a request carries no `x-account-id` header, the limiter keys it on the IP address instead.

Unlike the other two, the deauthorization check is a pre-submission test. It sends the simulated `app_deauthorized` event for the test account, fetches that account's installation, and asserts that the result is null, which shows the installation was deleted.